**What are the gotchas for resuming Claude turns on Amazon Bedrock? I'd like streaming, and I was hoping to use message threads too.**

Streaming is fine, but threads aren't available. Resumable Messages, the beta (header `resumption-2026-10-08`) that continues a stopped turn with a resumption token, has these limits on Amazon Bedrock:

- **API choice on `bedrock-runtime`:** Use the InvokeModel API, with or without streaming. The Converse API doesn't support the feature.
- **Message threads:** They aren't available on `bedrock-mantle` or `bedrock-runtime`, whether or not Resumable Messages is enabled.
- **Batch inference jobs:** On both `bedrock-mantle` and `bedrock-runtime`, a request in an Amazon Bedrock batch inference job doesn't get a resumption token and can't send one.

The feature is also not available on Amazon Bedrock in AWS GovCloud.